The session event stream in Claude Managed Agents (`GET /v1/sessions/{id}/events/stream`) is a long-lived Server-Sent Events (SSE) connection that carries live events and has no replay. When the connection drops, for example on an httpx read timeout or a network blip, a new connection delivers only the events emitted after it opens. Anything the session emitted between the drop and the reconnection never arrives on the stream.